**Q: I definitely installed this plugin for another repo, so why does Claude Code put it under `available` here? Can I tell it apart from ones I never installed?**

The `available` array from `claude plugin list --json --available` includes marketplace plugins that are installed only for other projects, along with those that aren't installed anywhere. On Claude Code v2.1.349 or later, two fields help you separate them:

* `onlyInOtherProjects` is present and `true` when the plugin is installed only for other projects.
* `notInSettings` appears whenever `onlyInOtherProjects` does. It is `true` when no settings that apply in the current project turn the plugin on or off, and `false` otherwise.

Versions before v2.1.349 provide neither field.